**I can't find a `session.files_synced` type in the Python SDK**

*Self-hosted Claude Managed Agents. I need to wait until an agent's outputs are copied, but autocomplete shows no such event type. Can I still filter on it?*

Yes. The SDK has no type for `session.files_synced`, so pass it as a string. With the client pointed at your server, fetch the newest matching event until it's the sync event instead of the last tool result:

```python
betas = ["managed-agents-2026-04-01", "self-hosted-files-2026-12-09"]
event_types: list = ["user.tool_result", "session.files_synced"]

# Check every 5 seconds for up to 5 minutes
for _ in range(60):
    events = client.beta.sessions.events.list(
        session_id, types=event_types, order="desc", limit=1, betas=betas
    )
    if events.data and events.data[0].type == "session.files_synced":
        print("Files synced")
        break
    time.sleep(5)
```

Keep the limit, because a turn that changed no outputs sends no event. File events are in preview and subject to change.